**Q: We have a few shops, and keeping our Google Maps info and reviews up to date eats my week. Is there anything in OG Ads Manager for that?**

There is a component for it named business-profile. In the OG Ads Manager plugin for Claude, it covers Google Business Profile, which is the Google Maps listing, with Opus Growth. The plugin's marketplace page names locations, details, hours, categories and services, along with photos and videos, posts, and reviews and replies. Verification and performance insights are included as well. The page also says that every change to public content returns a preview first and applies only after you confirm.